**Audit worksheet: which SPIFFE tokens can reach the Claude API?**

Under Workload Identity Federation, Anthropic accepts a JWT-SVID (a SPIFFE workload's signed identity token) based on the federation issuer's keys and the federation rule's match. This worksheet examines both for a SPIRE deployment.

**1. Record the issuer's `jwks` type.** With `{"type": "discovery"}`, Anthropic obtains keys from a publicly reachable OIDC Discovery Provider by reading `/.well-known/openid-configuration` under `issuer_url` and following `jwks_uri`. Go on to item 5. With `{"type": "inline", "keys": [...]}`, meant for a provider the public internet cannot reach, the team owns an update at every rotation, and items 2 to 4 apply.

**2. Look for superseded keys.** Any key that SPIRE has replaced, and whose tokens have all expired, should be gone from the inline set. If it is left there, it stays trusted indefinitely.

**3. Confirm the order and pace of updates.** A new key belongs in the issuer before workloads present tokens signed with it. SPIRE's default rotation follows the CA schedule (`ca_ttl`, 24 hours), so a weekly manual review is too slow for that default.

**4. Check both halves of any automation.** A SPIRE Server BundlePublisher plugin, one of `aws_s3`, `gcp_cloudstorage` or `k8s_configmap`, configured with `format = "jwks"`, writes the JWT signing keys to external storage whenever they rotate, and no public discovery endpoint is required. That is the first half. The second is a call to the Admin API that updates the issuer's inline keys.

**5. Read each rule's `subject_prefix`.** An exact ID such as `spiffe://prod.example.com/ns/inference/sa/worker` is the narrow form. For `spiffe://prod.example.com/ns/inference/*`, list the workloads registered under that path. Keep the wildcard only if each of them should map to the rule's service account.